# Walkthrough: one tool call, two round trips in MCP

This walkthrough follows a client through Multi Round-Trip Requests (MRTR) in the MCP 2026-07-28 specification, using a tool that needs a GitHub username. A `prompts/get` or `resources/read` request would proceed the same way.

The client, which has declared `elicitation` support, sends `tools/call` with id 1. Instead of a tool result it receives an `InputRequiredResult`, which ends that first request:

```json
{
  "jsonrpc": "2.0",
  "id": 1,
  "result": {
    "resultType": "input_required",
    "inputRequests": {
      "github_login": {
        "method": "elicitation/create",
        "params": {
          "mode": "form",
          "message": "Please provide your GitHub username",
          "requestedSchema": {
            "type": "object",
            "properties": { "name": { "type": "string" } },
            "required": ["name"]
          }
        }
      }
    },
    "requestState": "AEAD-protected blob"
  }
}
```

Since `inputRequests` is present, the client is obliged to produce the inputs before it retries. (Had the field been missing, an immediate retry would be allowed.) It prompts the user and builds its responses under the same key:

```json
{
  "github_login": {
    "action": "accept",
    "content": { "name": "octocat" }
  }
}
```

Next the client repeats `tools/call` under id 2, sending this map as `inputResponses` along with the `requestState`. The state goes back exactly as it came, unchanged. A client that had received no `requestState` would be forbidden from supplying one.

On the server side, the retry is self-contained. The server rebuilds its context from `requestState`, reads the username, runs the tool and returns the final `CallToolResult` for id 2, having kept nothing in memory between the two calls.